`Example.tags` is order-sensitive in hillclimb state schema v2 (claude-api skill eval reports), where an `Example` is one row of the eval set. The report UI clusters rows by the first entry, `tags[0]`, which replaced the singular `category` field of schema v1. Entries after the first serve as secondary filters.

```json
{ "tags": ["sql", "joins", "long_input"] }
```

A row with these tags is clustered under `sql`, while `joins` and `long_input` are available for filtering.